**My callback handler compares `iss` to `https://auth.claude.com` and rejects every Claude Platform OAuth approval. What should I be checking?**

The issuer isn't the host that serves the endpoints. In the Claude Platform OAuth beta, the expected `iss` is `https://identity.anthropic.com/users`, so compare against that.

Once the person approves, `auth.claude.com` redirects the browser to your `redirect_uri` with three query parameters. `code` is the authorization code, which you exchange at the token endpoint, `https://auth.claude.com/v1/oauth/token`. `state` has to equal the value you sent in the authorization request. `iss` has to be present and match the URL above, so a callback with no `iss` fails the check just as a wrong value does.